**Moving a workspace between buckets without a gap**

A workspace whose old bucket is detached before the new one is attached can send new Sealed Safety Data to Anthropic-managed storage. To avoid that under Enterprise Frontier Safeguards (in beta), prepare the replacement while the current bucket stays attached: register it, then activate it through the Admin API. A single attach request then carries the replacement's ID in `safeguards_storage`. Where Transcripts and Safety Cases were going to the old bucket, that request also puts the new ID in `transcripts_storage`.